A graduate student has just finished her first batch of airline customer-service simulations and opens the output file, hoping to count how many tasks her agent got right. She sees a long JSON document and no obvious "passed" column.

The eval-audit-and-sweep skill, from Anthropic's "Picking the Right Model" workshop at Code with Claude, explains the layout in its tau2-bench reference file. tau2-bench is Sierra's evaluation harness, and every `results.json` it writes contains a list called `simulations`. Each entry in that list carries its outcome in `reward_info.reward`, where 1.0 marks a pass. To count passes, she goes through the entries of `simulations` and checks which ones have `reward_info.reward` at 1.0. The files themselves sit under `data/simulations/<name>/results.json`, with `<name>` being the slug given to `--save-to`.